When a task depends on a login or an executable that exists only on your host, a Claude Managed Agents agent can still get it done by delegation. The `gh` CLI authenticated on your machine is one example, and an eval script stored locally is another. Your process runs the command for an allowed request and returns the output, exactly as it would for a third-party API such as Linear's GraphQL endpoint. The mechanism is a custom tool handled host-side, using the `agent.custom_tool_use` and `user.custom_tool_result` events.